**Q: The cyber tiers on a Claude API user profile are labelled a, b and c. I assume `a` is the top level and includes the other two?**

No tier implies another, so that assumption would produce wrong results. The Cyber Verification Program's tiers appear in the `programs.cyber.tiers` map under three keys: `a` is Specialized Access, `b` is Red Team Access and `c` is Defense Access. If your feature depends on Defense Access, read the `status` under `c`, whatever `a` or `b` say. Anthropic may add tiers, so write your parser to ignore any key it does not recognize rather than failing on it. To see tier keys, retrieve the profile, because the list of user profiles gives `{}`. Also send no user-profiles beta header, because `user-profiles-2026-09-04` and earlier headers omit `programs`.